**When a backend provider goes down, my code filters its tools out of `tools` until it recovers. That's the clean way on the Claude API, right?**

Not in a conversation that replays `thinking` blocks. Preserved thinking's prefix check needs the content before each block to be unchanged, and deleting an entry from the `tools` array changes it, producing the break `tool_set_changed`. Never remove a tool from the array mid-conversation.

Withdraw it instead: send a `tool_removal` block and leave the tool's definition where it is. Your executor should still handle the tool's name, and if the model calls it anyway, return an ordinary "not available" error. Note that `tool_removal` relies on mid-conversation `role: "system"` messages, which some models, including Claude Sonnet 5, don't accept.